**Which Ruby SDK release covers custom tool policies and asynchronous tools**

Setting a policy on a custom tool in Claude Managed Agents from Ruby relies on `permission_policy`, and Managed Agents sessions and deployments carry a field named `async_tools`. Both reached Ruby developers on 2026-12-09. That day also brought `capabilities.async_tools`, a tool called `wait_20261101`, and `status` on tool results, which together made up async tool support. All five additions came in version 2.19.0 of the Anthropic Ruby SDK.